A CA fingerprint inventory lists the certificate authority (CA) fingerprint of every install of a Claude Enterprise MCP tunnel, and you take it before removing one of them. Stopped installs belong in it, as do installs that share a cluster or host. On Helm, print each fingerprint using that install's own name and cluster context. On Docker Compose, print it from the install's own deployment directory. Record the result for each install.